**Q: We're on a Zoom Business account, so QSS should already be included. We just point it at a URL and go?**

The account type qualifies, but it is not enough alone. The QSS monitoring use case in the partner-built Zoom plugin for Claude lists these prerequisites for Zoom QSS (Quality of Service Subscription): a Business or Enterprise Zoom account, the QSS add-on subscription, and a configured webhook endpoint. QSS is an add-on, and the plugin says to contact Zoom sales to add it to your account. A fourth item, an internal dashboard system, appears on the list as recommended. You meet the first prerequisite, and you still need the add-on and the webhook endpoint.